**Worked example: wrapping up April for Okonkwo Mechanical**

The close-month skill, from Anthropic's Small Business plugin in anthropics/knowledge-work-plugins, illustrates its close packet with an example business, Okonkwo Mechanical:

> "April closed at USD 84,200, up 6% on March. Margin held at 38%. Two receipts outstanding. The 30-day forecast is USD 11,400 net at the midpoint — Rosewood's USD 12,400 is the swing."

These figures map onto the one-paragraph recap that the skill tells Claude to end with. Revenue and margin are USD 84,200 and 38%. The gaps still open are the two receipts. The 30-day forecast midpoint is USD 11,400 net, and Rosewood's USD 12,400, called the swing, fills the place of the top risk. A complete recap also needs the file paths, which the quoted lines do not include.

In the HTML artifact that accompanies the recap, the reconciliation and flagged items form a table whose amounts are set in tabular-nums. Each row gets a status pill. Reconciled rows are marked good. A missing receipt that the owner chose to skip would be marked warn, and one left unresolved would be marked critical.

The skill then lists three possible follow-ups. `invoice-chase`, triggered by "Who owes me money?", works on the accounts receivable that the close has just confirmed. `/report-pack`, offered as "The weekly pack, on schedule", makes the numbers recur. `/plan-payroll`, triggered by "can I make payroll", is offered if the forecast flagged a payroll risk, and the quoted April summary mentions none.